**Q: The scrap dollars in the Claude for Manufacturing morning report are an estimate rather than something finance has booked, correct?**

Correct. The plugin's daily-production-report skill prices scrap as scrap × standard cost and labels it where printed, as in "$180 scrap, estimated at standard cost". The figure is exposure, not a booked loss. Downtime is priced as downtime × the plant's configured cost-per-hour, and with no rate the downtime dollars are unknown, never $0.

The skill prices losses because dollars register in a production meeting where raw counts do not. Its example contrasts "47 parts scrapped" with "$8,400 of scrap, 71% of it on one part number", which is the same data multiplied by a cost.